# Test plan for an application's handling of Claude `wait` calls

These cases cover an application that uses async tools on the Claude Messages API. A *running call* was answered with `status: "running"`, and a *late result* is a further `tool_result` for it. *Holding* means leaving Claude's `wait` call unanswered for a while. The tool is declared as `{ "type": "wait_20261101", "name": "wait", "max_wait_seconds": 300 }`. Expected strings follow Anthropic's recommended wording, which the API doesn't check, so only these tests catch drift.

| Case | Setup | Expected behavior |
| --- | --- | --- |
| 1 | `wait` with no running call | No hold, since no result can arrive; `No call is running.` |
| 2 | `wait` plus another tool call, one call running, no late result | No hold; `No news. The wait ended after 0 seconds.` |
| 3 | As case 2, but the other call is a server tool or MCP connector call with no result | No hold |
| 4 | `wait` alone, `timeout_seconds` 900, nothing finishes | Hold 300 seconds, the smaller value; `No news. The wait ended after 300 seconds.` |
| 5 | `wait` alone, a running or final late result becomes ready | `A result arrived.` |
| 6 | User writes during a hold | Hold ends; wait answer and late results come first, user text last, in one message |

Case 2 exists because one message answers all calls of a response, so a hold would delay the other tool's first result. The seconds figure counts whole seconds.

In case 6, when a call remains running, check that the answer's `content` ends with a space plus Anthropic's recommended instruction about handling the user's message.

Add two more checks: remove both limits and confirm that any fallback limit of your own applies, because otherwise none exists; and confirm that a stuck call is ended early, because Claude can wait again after each limit.